The team behind a recipe-planning app rebuilds its system prompt on every request and sometimes trims old messages. Nobody remembers all the places where this happens, and a manual hunt looks slow. It matters on Claude models with preserved thinking, such as Claude Sonnet 5.5: a thinking block you send back is tied to `system`, `tools`, and every earlier message, and changing any of them can produce a 400 error.

Claude Code can check the code for you. Run `claude update` first. Then, in the repository that builds your Claude API requests, enter this prompt:

```text
/claude-api preserved-thinking-migration
```

The fixes belong wherever the code alters `system`, `tools`, or an earlier message from one request to the next. If you use a different coding agent, ask it to fix each of those places.